Seat labels such as 12C need only a digit class, a short quantifier, and a bracketed range in a Claude structured outputs schema:

```json
{ "type": "string", "pattern": "^\\d{1,2}[A-F]$" }
```

The anchors make this a full match, and partial matching is supported as well. Also available for JSON outputs and strict tool use are `.`, `\w`, `\s`, groups `(...)`, and the quantifiers `*`, `+`, and `?`. Complex expressions might return 400 errors, so simplicity pays off in the `pattern` keyword. On Claude 5.5 and earlier models, some rules and limits are different.